**So Anthropic's case for AI in life sciences is really just about efficiency, right?**

No. Anthropic's Enterprise AI Transformation Guide for Life Sciences says directly that "the deeper change goes beyond efficiency." Anthropic argues that AI-first life sciences organizations bring therapies to patients faster and catch safety signals earlier. It also says they draw out insight that lies buried in decades of clinical and real-world data. The argument extends to how people spend their working time: in Anthropic's account, these organizations free every scientist to focus on discovery and every regulatory team to build stronger submissions. Shorter timelines are part of the vision, but Anthropic treats these effects on patients, safety, data and staff as the deeper shift.